**I asked `/btw` in Claude Code to open a file and check a function, and it didn't. I thought it was just regular Claude in a popup?**

It isn't quite that. A `/btw` side question in Claude Code has no tool access, so it can't go and read a file. Its answer comes only from what is already in context.

That context is the conversation itself: the messages you've sent, Claude's replies, and the tool results gathered so far. So `/btw` handles questions about code Claude has already read, decisions it made earlier, or anything else from the session. If the function's code isn't anywhere in the conversation yet, the side question has nothing to draw on. Finding out something new is a job for a subagent, which does have tools.